Sending 250 images in one Claude API request is within the count allowed on some models and over it on others. A single request accepts up to 600 images or PDF pages, but only 100 where the model's window is 200k tokens. The deciding property is context window size, which goes up to 1M tokens depending on the model, with 1M on most Claude models. Request size limits apply too and can be hit first.